An administrator at a game studio is reviewing a teammate's script that edits agent sessions through AWS. The URL holds a region and a session ID and nothing more, and he wants to see where the request states which of the studio's workspaces it is meant for.

On Claude Platform on AWS, the example for Managed Agents Update Session (the beta `POST /v1/sessions/{session_id}` operation) names the workspace in a request header:

```bash
-H "anthropic-workspace-id: $ANTHROPIC_AWS_WORKSPACE_ID"
```

The header is `anthropic-workspace-id`, and its value comes from the shell variable `$ANTHROPIC_AWS_WORKSPACE_ID`. It is sent together with the AWS SigV4 signing options and the `x-amz-security-token` header to `https://aws-external-anthropic.$AWS_REGION.api.aws/v1/sessions/$SESSION_ID`. The Google Cloud (Anthropic managed) example handles this differently, placing the workspace ID in the URL path, so a script copied from that version would lack the header line.